**Q: I assumed the Claude Agent SDK Excel Demo just dumps plain values into one sheet. Is there more to it?**

There is considerably more. In the Excel Demo, Anthropic's Electron desktop sample for the Claude Agent SDK, you supply your requirements and Claude creates complex spreadsheets based on them. Formula management is one of its features, covering Excel formulas, calculations and automatic recalculation. A workbook can contain multiple related sheets rather than a single tab. The output can also be styled, with headers, colors, borders and formatting.

LibreOffice is an optional prerequisite that the demo uses for formula recalculation. The application itself is a demonstration for local development only and should not be run in production or at scale.